**Set `CLAUDE_CODE_AUTO_MODE_MODEL`, and Claude Code acts as though it isn't there. Any idea?**

Check whether your organization restricts models. Administrators can set `availableModels` in managed or policy settings as an allowlist of the models Claude Code users may select. If the model you put in `CLAUDE_CODE_AUTO_MODE_MODEL` is blocked by that list, Claude Code ignores the variable. It then picks the model for its auto mode classifier requests exactly as it would if you had never set the variable.

To avoid this block, point the variable at a model the allowlist permits, or ask an administrator to add the model you want.